**Worked example: an afternoon in VS Code with Claude Code 2.1.274**

Priya updates the Claude Code extension for VS Code to version 2.1.274, released September 17, 2026, and works on a web project.

She first wants to see what Claude has remembered. The release added two entries to the Customize menu. She opens **Memory** and finds the auto-memory toggles, her saved memories and the memory folders. To change the project's written guidance she picks **Instructions**, the entry that edits the CLAUDE.md files.

Next she notices that the editor group Claude opened in is locked. The `claudeCode.lockEditorGroups` setting arrived in this version to stop Claude from locking those groups, so she changes it.

Midway through a refactor she reloads the window. The interrupted step continues afterward, and the chat labels it. This was new in 2.1.274. Had she preferred no continuation, the Claude Code: Continue After Reload setting would turn it off.

A plugin she uses keeps sample data in Git LFS, and the files in its clone turn out to be pointers. The release changed plugin and marketplace clones to leave LFS files that way. She fetches the real content from inside the checkout:

```bash
git lfs pull
```

Finally she runs `/code-review`. Her model has no tuned review settings of its own, so the command uses the leaner inline review prompts that 2.1.274 put in place for such models, and it does not spawn many review subagents.